**What do I need to have ready for Task 1 of initiating-coverage?**

Only a company name or ticker symbol. Task 1, Company Research, is fully independent within the initiating-coverage skill, which ships in the equity-research plugin of Anthropic's financial-services repository. Its purpose is to research the company's business, management, competitive position, industry and risks.

The skill tells Claude to confirm that a name or ticker was provided, load the detailed instructions from `references/task1-company-research.md`, carry out the qualitative research workflow, and deliver the research document. A request such as "Use initiating-coverage skill, Task 1 for Tesla" supplies everything that the task requires.